**Allowing long quiet gaps in a stream on Node.js**

*Before shipping: which settings govern a Claude stream that has started but sends nothing for a while? Anthropic TypeScript SDK, Node runtime.*

Two limits apply, and each is 5 minutes. The SDK fails a started stream after 5 minutes without data by default. `streamIdleTimeout` changes that on the client or a single request, taking milliseconds, or `null` for no limit. Separately, `fetch` on Node.js has a 5-minute limit of its own.

To allow 15-minute gaps, raise both, using `Agent` from `undici` version 7:

```typescript
import Anthropic from "@anthropic-ai/sdk";
import { Agent } from "undici"; // version 7

const client = new Anthropic({
  streamIdleTimeout: 15 * 60 * 1000,
  fetchOptions: { dispatcher: new Agent({ bodyTimeout: 15 * 60 * 1000 }) }
});
```

The `timeout` option plays no part here, since for streams it covers only the wait for response headers.